**Which replacement for a forced call fits your organization**

Whether your organization uses customer-managed encryption keys decides how a forced tool call gets rewritten for Claude Fable 5.2. Without such keys, tell the model plainly to call the tool and declare it with `strict: true`, or move to JSON outputs. With them, those structured output features are off the table for Claude Fable 5.2, so give the instruction and check the tool input yourself. Whenever the tool stays, the forced `any` or `tool` value gives way to `tool_choice` `auto`.